At a manufacturing company, Ravi pushes a Claude Code policy to laptops through device management. A colleague later added a different policy in the claude.ai console, and now Ravi's values seem to be ignored. He assumed that the two would be combined.

Both belong to the managed tier, the top of the Claude Code settings hierarchy, but they aren't equal. Server-managed settings, set in the console on Team and Enterprise plans, rank above endpoint-managed settings such as Ravi's. By default, Claude Code selects one managed source by rank and reads keys from it.

There are per-key exceptions. The `env` block, for example, mostly merges per key across admin-controlled sources on Claude Code v2.1.223 or later. If Ravi wants every source to apply, Claude Code offers composing every managed source as an alternative to the default. Running `/status` shows which managed source is active.